**`/code-review --fix` in Claude Code 2.1.152**

`/code-review --fix` is Claude Code's review command run with the `--fix` flag:

```
/code-review --fix
```

Version 2.1.152 made it apply review findings to the working tree after the review, surfacing reuse, simplification and efficiency suggestions. In that version, `/simplify` invoked `/code-review --fix`. Version 2.1.154 later changed `/simplify` to run a cleanup-only review.